Prompt caching, which lets a request reuse a prefix already processed for an earlier request, is described in Anthropic's guide to the anatomy of effective commerce agents as the largest cost-reduction candidate for these agents. According to the guide, cache writes carry a premium of roughly 1.25x, and a cached prefix pays for itself on its second use. Customer-facing applications with large volume have an opportunity to reach very high cache levels while using the default 5-minute cache expiration, which is the cheapest option.